**Why is Claude's streamed thinking text blank?**

*So I've got adaptive thinking on with Claude Opus 5.6 through the Claude API Python SDK, and I expected to see the reasoning, but the thinking text is empty. Did I break something?*

Nothing is broken. The `display` setting inside `thinking` defaults to omitted on Claude Fable 5/5.1/5.2, Mythos 5/5.1/5.2, Opus 4.7+ and Sonnet 5+, and that default leaves the thinking text empty. Visible summaries are opt-in, through `"display": "summarized"`:

```python
with client.messages.stream(
    model="claude-opus-5-6",
    max_tokens=64000,
    thinking={"type": "adaptive", "display": "summarized"},
    messages=[{"role": "user", "content": "Analyze this problem"}]
) as stream:
    for event in stream:
        if event.type == "content_block_delta":
            if event.delta.type == "thinking_delta":
                print(event.delta.thinking, end="", flush=True)
```